**Bare multiples are fine in the Market Researcher's M&A deal table, right? Just "X.Xx" with no label?**

No. The schemas reference (`references/schemas.md`) of the competitive-analysis skill, in the Market Researcher agent plugin of Anthropic's anthropics/financial-services repository, tells Claude to state the methodology behind each deal multiple. The multiple is written as either "X.Xx EV/Revenue" or "X.Xx EV/EBITDA". EV is enterprise value, and EBITDA is earnings before interest, taxes, depreciation and amortization, so the label shows which figure the enterprise value was divided by. The instruction sits directly under the skill's M&A transaction table template, which has a Multiple column for this value.